Putting a 7-day limit back doesn't give each session a fresh 7 days. If cleanup stayed disabled for three weeks after you rolled back self-hosted Claude Managed Agents, a session untouched for that whole stretch has three weeks of idle time. Its `/workspace` files can be gone minutes after the limit takes effect, along with those of all other sessions past it. Copy what you want to keep before you turn idle cleanup on again.